`connect()` in the `ReconnectingWebSocket` example of the Zoom plugin's WebSocket guide (Anthropic's knowledge-work-plugins repository) fetches a fresh access token through `getAccessToken` every time it runs. A successful `open` resets the attempt counter to 0. The `close` event triggers `scheduleReconnect()`, as does an exception thrown during the connection attempt. The `error` handler does nothing beyond logging.

```javascript
this.ws.on('open', () => {
  console.log('Connected successfully');
  this.reconnectAttempts = 0; // Reset on successful connection
});

this.ws.on('close', (code, reason) => {
  console.log(`Disconnected: ${code} - ${reason}`);
  this.scheduleReconnect();
});

this.ws.on('error', (error) => {
  console.error('WebSocket error:', error.message);
});
```